An architect at an insurance firm is listing known weaknesses before a pilot. He asks whether a parsing bug near the agent's traffic could hand the agent something powerful.

The openshell-policy reference in anthropics/claude-quickstarts names one such gap. With `stack/openshell`, every NVIDIA OpenShell sandbox's supervisor container holds the gateway client certificate, which can approve rules, create sandboxes and read sandbox logs. This happens because `make pki` makes one client certificate and `gateway.toml` names it as the Docker driver's `guest_tls_cert`.

The supervisor is the container that ends TLS and parses the agent's traffic, so a bug there would put the certificate in the agent's hands. According to the reference's ARCHITECTURE.md, a second certificate for supervisors, with a subject the gateway maps to no user, would close the gap. Which subject that is needs NVIDIA's word, and it remains an open point.